A developer who wants to find Zoom users by first name may have to fetch the user list page by page and do the filtering client-side, in their own code. The reason is that a first-name search is not always available as a direct filter in the Zoom REST API. This pitfall is recorded in "User Management (Create/List/Update)", an example doc from the rest-api skill of the partner-built Zoom plugin in Anthropic's knowledge-work-plugins repository.